The organization settings endpoint of the Claude Compliance API shares its scope with the other organization endpoints:

```text
GET /v1/compliance/organizations/{organization_id}/settings
```

It requires `read:compliance_org_data`, and its 403 message also names `read:org_audit` under `Needed one of:`. The similarly named `read:compliance_org_settings` is retired. That scope authorizes no request, and it cannot be selected or granted when a key is created.